**An unfamiliar label in Claude's reply proves nothing**

Users of an application built with async tools on the Claude Messages API may notice a short label in Claude's responses or thinking that the application never sent. It can be the reference that the API gives each async call, a slow tool call whose result is delivered later. Anyone with access to those responses or that thinking is able to read the label. Its presence next to some text is no evidence that the text is the call's real result, so an application shouldn't treat the reference as a check of authenticity.